**API keys and the Admin API: two changes on January 7, 2027**

API keys and the Admin API both changed on January 7, 2027. API keys lost, by default, the ability to perform sensitive actions in a Claude Console organization, with inviting members as one example of such an action. The Admin API gained the ability to manage admins. That addition applied to most Claude Console organizations rather than to every one of them.